**Tool Reference: The Versine Plugin for Claude**

Versine, a plugin on the Claude marketplace, lets users send, request and split money with friends from within Claude. Its listing says that the user approves every payment in the Versine app. The plugin offers 23 tools, grouped here by what their names indicate.

| Group | Tools |
|---|---|
| Paying and requesting | `settle_up`, `settle_up_group`, `ask_to_settle`, `ask_to_settle_group`, `cancel_request`, `get_request_approval` |
| Scheduling | `schedule_settle_up`, `list_scheduled_settle_ups`, `pause_scheduled_settle_up`, `schedule_request`, `list_request_schedules`, `stop_request_schedule` |
| Contacts | `add_contact`, `find_contact`, `list_contacts`, `update_contact` |
| Other tools | `get_balance`, `get_gifts`, `get_permissions`, `get_status`, `list_activity`, `list_my_actions`, `submit_feedback` |

Several patterns show up in the names. Two of the paying and requesting tools have a counterpart ending in `_group`: `settle_up` pairs with `settle_up_group`, and `ask_to_settle` pairs with `ask_to_settle_group`. The remaining two, `cancel_request` and `get_request_approval`, both refer to requests.

The six scheduling tools split evenly into two sets of three. Settle-ups have a tool to schedule, a tool to list and a tool to pause. Requests have a tool to schedule, a tool to list and a tool to stop. The verbs differ between the sets, so the correct names are `pause_scheduled_settle_up` and `stop_request_schedule`.

Four tools carry the word "contact" and use the verbs add, find, list and update. Of the seven remaining tools, four begin with `get_`, two begin with `list_`, and one, `submit_feedback`, begins with `submit_`.